**Waiting more than half an hour for a notification**

Viktor, on a Max plan, has Claude Code in VS Code listen for events from his deployment tool, which is connected as an MCP server. His deployments often take over an hour, so he kept a timer to remind himself to subscribe again every 30 minutes.

He can drop the timer. Claude Code 2.1.352 (December 17, 2026) changed subscriptions to events from MCP servers so that they no longer end after 30 minutes in Remote Control, VS Code and Claude Desktop sessions.

Subscribing to events from MCP servers was added in 2.1.349 (December 16, 2026) as an opt-in beta on Pro, Max and Ultra, so a teammate who wants the same setup has to opt in on one of those plans.